# Troubleshooting: compaction did not happen in the Go SDK tool runner

These entries cover the Anthropic Go SDK tool runner, the loop between Claude and your tools, used with the `compact-2026-09-04` beta. There, `runner.CompactBeforeNextTurn()` schedules a compaction that replaces the message history with a summary.

**`NextMessage()` or `NextStreaming()` returns an error after scheduling.** Look at `ContextManagement`. As long as it holds a compaction edit (`compact_20260112`), the scheduled compaction is never sent, the next call fails and the pending compaction is discarded.

**An error appears after setting `Compaction` in `Params`.** The runner rejects that param, since each request in the loop would compact again. The next `NextMessage()` or `NextStreaming()` call clears it and reports an error. Schedule with `CompactBeforeNextTurn()` instead.

**A warning on stderr, and the history is unchanged.** The API returned no summary, so the runner kept the messages it had.

**The compaction request failed.** You receive the error and the runner makes no retry. If you continue the run, call `CompactBeforeNextTurn()` again.

**The run ended with a stderr warning and no compaction.** The final turn was cut short with tool calls that never ran, as with `max_tokens`. With the resumption beta, the same skip applies when the turn's last complete block is thinking or a server tool's call or result.

**The run ended at the cap or after a `break`.** Reaching `MaxIterations`, the limit on API calls, or abandoning iteration also skips the pending compaction.

**The stream ended with an error mid-compaction.** On the streaming runner, code replaced or appended to `Params.Messages` while the compaction response was streaming. Your messages are kept. Other params may still be changed during that time, and the compaction message is available from `runner.LastMessage()` after the turn's events are consumed.